# Worked example: reading part of a Managed Agents session history

A developer calls List Events (`GET /v1/sessions/{session_id}/events`) on a Claude Managed Agents session (beta, Claude API). Results are sorted by `processed_at`, ascending by default. The `data` array includes these types, in this order:

```
user.define_outcome
span.model_request_start
span.model_request_end
session.updated
system.message
```

**First event.** This is the echo of the `user.define_outcome` input that the client sent. Its `description`, the statement of what the agent should produce, was copied from that input. The developer notes the `outcome_id`, an `outc_` ID that the server generated, because later `span.outcome_evaluation_*` events and the session's `outcome_evaluations` list point to it. The event shows `max_iterations` of 3, which is the default number of evaluate-then-revise cycles before giving up. The highest permitted value is 20.

**Second and third events.** The agent made a model request. The end event marks its completion, and its `model_request_start_id` equals the `id` of the start event. Subtracting the two `processed_at` timestamps gives the request's duration. `model_usage` holds the tokens for that request alone, and `is_error`, which is a boolean or null, reports whether it resulted in an error.

**Fourth event.** It contains `type`, `id`, `processed_at` and `title`, and nothing else. An UpdateSession request changed the title. Since `session.updated` carries changed fields only, the missing `agent` and `budget` were not part of the update. Configuration changed this way applies from the next turn.

**Fifth event.** A mid-conversation system message was appended to the session as a `role: "system"` turn. Its `content` can hold text blocks only, for example:

```json
[{"type": "text", "text": "Keep the summary under one page."}]
```